After each sheet of a financial model has been validated, the three statements still need to be confirmed as properly integrated. Four differences that should equal zero test this: assets less liabilities less equity; the cash flow statement's ending cash less balance sheet cash; income statement net income less the net income that opens the cash flow statement; and prior retained earnings plus net income less dividends less ending retained earnings on the balance sheet, adjusted for stock-based compensation or other items where needed. Claude applies these tests under the 3-statement-model skill of the model-builder plugin in the anthropics/financial-services repository.